**We're nearly always the acquirer. I take it the corporate-legal plugin locks our profile to buy-side once I say so?**

It doesn't. "Don't hard-code buy-side" is one of the failure-mode rules in the cold-start-interview skill, the setup interview for the corporate-legal plugin in Anthropic's claude-for-legal repository. The house practice profile, which is the standing config for your team, captures your tendency, but Claude is told to write it to be side-agnostic. The actual posture is set deal by deal when you run `/corporate-legal:cold-start-interview --new-deal`, which asks whether that deal is buy-side or sell-side and allows the answer to differ from the house default.